A startup founder has an idea for changing the Model Context Protocol (MCP), but it won't be ready for the specification release targeted for March 30, 2027. He wants to know when the following rounds start taking shape so that he can set aside time for them.

The MCP roadmap, last updated 2026-11-16, gives two planning dates on the protocol's six-month release cycle. Planning for the September 2027 release begins in late January 2027, which is before the March 2027 release is due to ship. Planning for the March 2028 release begins in late July 2027. If he aims for September 2027, late January 2027 is the date for his calendar; if he needs longer, late July 2027 is the next one. The roadmap describes current thinking, and priorities may shift.